**Agent, environment and session are all created and I have three IDs. What sets the work in motion?**

A user event does. Events are the messages your application exchanges with the agent in Claude Managed Agents (beta). Once you send one, the platform provisions a sandbox, and the environment configuration determines how that sandbox is built. Next comes the agent loop, where Claude reads your message and determines which tools to use. In the Python SDK, open the stream first and then send the event:

```python
with client.beta.sessions.events.stream(session.id) as stream:
    client.beta.sessions.events.send(
        session.id,
        events=[
            {
                "type": "user.message",
                "content": [{"type": "text", "text": "Write and run a script that prints 10 primes"}],
            },
        ],
    )
    for event in stream:
        if event.type == "session.status_idle":
            break
```